**How do tickets physically get from the support system to my Claude routing code? What are my options?**

You have two, and they are named for the direction in which tickets move. With the push-based option, the support ticket system sends a webhook event to your routing service, and that event triggers your code to classify the intent and route the ticket. With the pull-based option, your code asks the support ticket system for the latest tickets on a schedule that you set, then routes them at pull time. Both options need the Claude routing script wrapped in a service, and the APIs that your ticketing system offers determine which one you go with.